**Questions and answers on tooling for the Sentry autofix quickstart**

*What software does the project require?*
The Sentry autofix quickstart (`managed-agents/sentry-autofix` in `anthropics/claude-quickstarts`) needs `@anthropic-ai/sdk` at 0.125.0 or newer, `jq`, and version 1.34 or newer of the `ant` CLI.

*Why that `ant` version?*
Release 1.34 was the first whose `ant apply` manages vaults, and a vault is one of the resources that this project applies.

*Which command creates the Claude Managed Agents resources?*
After `ant auth login` and `npm install`, `./agents/setup.sh` does it by running:

```bash
ant apply --yes agents/issue-fixer
```

The agent, environment and vault are created or updated, and their IDs land in `claude-lock.json` for the app to read.

*Why might the script seem to hang the first time?*
When the vault lacks a credential for `https://mcp.sentry.dev/mcp`, the script goes on to the Sentry login and waits for the user to consent in a browser. The command needs a long timeout, or the user can run it in their own terminal.

*What does `./start.sh` provide?*
It installs the Sentry plugin for Claude Code. The project's CLAUDE.md has Claude Code use that plugin to show the organizations and projects the user can access, and the user makes the choice of target. An unauthenticated `sentry` MCP server is fixed by the user running `/mcp` and signing in.

*How does Claude Code get SDK field names right?*
CLAUDE.md directs it to invoke `/claude-api` first when setting up or debugging. That loads the Managed Agents API reference, which it is to use as the source of truth instead of guessing.